Marisol runs the front office of a small dance school and already uses Claude to draft schedules and parent emails. She wants a simple app for the school, but she has never written code and wonders whether she can build one in the chat she already works in.

Jotform App Builder is a connector made for this kind of job. A connector links an outside service to Claude, and this one is for building and managing no-code apps with AI, directly in Claude. "No-code" means the app is made without programming. School apps are among the kinds its listing names, along with CRM apps, event apps and internal tools.

Marisol can find it in the Claude marketplace at claude.com/marketplace/plugins/jotform-apps. The page has an "Add to Claude" link, which opens in a new tab.